# Design review: planning notes for a Claude Managed Agents deployment on AWS

A draft plan for Claude Managed Agents (beta) said "we'll use AWS and self-host the sandbox." The review raised these comments.

**"AWS" names two different offerings.** With Amazon Bedrock, the operator is AWS, built-in tools run in your AWS account or on your own machine, and you set it up from AWS's documentation. With Claude Platform on AWS, the operator is Anthropic, as it is for Claude Models on Google Cloud (Anthropic managed). The authors confirmed they meant Claude Platform on AWS, which the remaining comments assume.

**Remove the environment key task.** The draft had the worker, the program that executes the agent's bash and file calls on the team's hosts, authenticating with an environment key. On Claude Platform on AWS, it uses the platform's credentials instead.

**The application's credentials stay.** Moving from an Anthropic-run cloud environment to a self-hosted sandbox preserves the AWS credentials the application already uses, along with the agent definition, skills and MCP servers.

**Two dependencies break.** The agent currently relies on repository skill discovery and on environment variable credentials in vaults. Both are cloud environment features that self-hosting gives up, so the plan has to account for their absence.

**Memory needs a decision.** The draft assumed memory stores would follow the agent. On this platform they are restricted to sessions in a cloud environment, so the team must either do without them or not self-host those sessions.